**Q: My understanding is that Qonto's AI Lab uses Claude for its own day-to-day work too, and not only inside the customer-facing agents. Correct?**

That is correct. Anthropic's case study on Qonto says the AI Lab, the 15-person team that built the agents in the Qonto app, also runs on Claude internally. The tools differ by role. Engineers work in Claude Code daily. Product and design teammates work mainly in Claude Cowork, along with Claude Design. This internal use is in addition to the customer-facing agents, whose most complex work runs on Claude through Amazon Bedrock.